**Q: Someone told me the Promptless plugin for Claude has about a dozen tools, all for docs content. True?**

The count is higher than that: the Promptless listing on the Claude marketplace shows 19 tools. Six deal with documentation collections, files and search, such as `search_documentation` and `edit_documentation_file`. Four are suggestion tools, such as `get_suggestion_diff`, and they are joined by `request_changes`. Another six are task tools, such as `submit_documentation_task` and `get_task_status`. That accounts for 17. The remaining two are `connect_integration` and `get_account_status`, whose names refer to integrations and the account, so the list is not limited to tools for documentation content.